Users of a music production assistant on Claude Opus 5.6 connect hardware synthesizers while chatting, and the app learns each device's controls only at connection time. It cannot list those tools when the conversation starts.

Mid-conversation tool changes (beta) handle this under the `inline-tools-2026-09-15` header. On the Claude API, Claude Platform on AWS, Claude Models on Google Cloud (Anthropic managed) and Microsoft Foundry, that header covers adding and removing tools, and a `tool_addition` block can carry a full definition instead of a `tool_reference`. A Python example, appended to `messages[]`:

```python
{"role": "system", "content": [
    {"type": "tool_addition", "tool": {"type": "tool_definition", "definition": {
        "name": "set_filter", "description": "Set the synth filter type",
        "input_schema": {"type": "object", "properties": {"mode": {"type": "string"}}}}}},
]}
```

Bedrock Mantle and Vertex lack this option, since they offer only the by-reference header `mid-conversation-tool-changes-2026-07-01`. During the beta, the computer use and browser use tools can't be defined this way; declare them in `tools` and add them by reference.